**Q: I'm shortening Anthropic's scope instruction for Claude Fable 5.1. The last line seems redundant. What is it doing there?**

It sets the boundary of everything before it. The earlier sentences tell Claude Fable 5.1 what to leave out of a coding change: fixes for pre-existing bugs, optimizations, extensions the task didn't mention, and surplus committed test files. The closing line states that these limits apply to extras only:

```text
This is about extras only: implement every behavior the task asks for, completely.
```

So if a ticket lists four behaviors, all four must still be built in full. The reported result, substantially fewer unrequested additions with no measurable change in task success, describes the instruction with this sentence included.